**Two checks for a missing STS operation**

An AWS workload asks STS for an identity token to federate to the Claude API, and its STS client answers that no such operation exists. Two things deserve a check. First, set an explicit region on the client, for example `us-east-1`. Second, verify that the AWS SDK version in the workload contains the API. The region matters because `GetWebIdentityToken`, the operation behind the STS path of Workload Identity Federation, is available on regional STS endpoints only.